**Moving to Claude Platform on AWS: does our middleware come along?**

*We use SDK middleware against the Claude API for both Messages calls and Managed Agents calls. What's the status if we switch platforms, and is any model excluded?*

Claude Platform on AWS has the same support as the Claude API, and so does Claude Models on Google Cloud (Anthropic managed). On all three, Anthropic SDK middleware (the hook that runs your code before a request is sent and after the response arrives) stands as follows:

| API | Status | Models |
| --- | --- | --- |
| Messages API | Available | All models |
| Managed Agents | Beta | All models |

No model is excluded in either row. For Managed Agents, middleware covers your client's calls to that API and does not see the model calls inside the agent's loop.